**Q: Which products does the CIO FAQ in Anthropic's Claude for legal adoption roadmap actually apply to?**

Two products fall within the scope of that FAQ for CIOs and IT leaders: Claude.ai, meaning web and desktop chat, and Claude Cowork, the desktop application. Its questions on hosting, endpoint installation, retention, identity controls and privilege are framed around those two surfaces.

Custom applications built on the Claude Platform are treated differently. According to Anthropic, those applications have additional configuration options, and those options are handled directly with the account team. A legal IT leader evaluating a custom build on the Claude Platform would take configuration questions to the account team, while a leader evaluating Claude.ai or Cowork can start from the FAQ's answers.